An expense-tracking app lets people hand over a batch of scanned receipts in one request to Claude. Its developer, Aisha, plans to have her connector's server accept all of them using each user's login token, because that worked when she tested one receipt.

For batches, Claude's file transfers (the experimental MCP extension `io.modelcontextprotocol/files`) need the other setting. Each file gets an upload target, the object that says where Claude sends it. With `credentials` set to `"include"`, Claude uses the tool call's `Authorization` header and has to start each upload within five minutes of the server's response. Claude can send the files one after another, so they all share that window. A server that returns several upload targets should set `credentials` to `"omit"`. Aisha then makes each URL carry its own authorization, such as a short-lived signature that works for one file's upload.